Two programs can behave differently on a machine whose only Claude API credential is an OAuth profile. One constructs the SDK client as a bare `Anthropic()`, and it authenticates, because the SDK finds the stored profile by itself. The other fetches `ANTHROPIC_API_KEY` directly and gets no benefit from the profile. The profile in question comes from `ant auth login`, and subsequent `ant` CLI commands use it without extra setup too.